Typed models are the rule in a freight-quote company's codebase, so before adding bulk summaries of carrier contracts, the developer needs to know which fields to declare and which may be empty. The Message Batches API answers a create call with a batch object of nine fields. This is the example response for a two-request batch:

```json
{
  "id": "msgbatch_01HkcTjaV5uDC8jWR4ZsDV8d",
  "type": "message_batch",
  "processing_status": "in_progress",
  "request_counts": {
    "processing": 2,
    "succeeded": 0,
    "errored": 0,
    "canceled": 0,
    "expired": 0
  },
  "ended_at": null,
  "created_at": "2024-09-24T18:37:24.100435Z",
  "expires_at": "2024-09-25T18:37:24.100435Z",
  "cancel_initiated_at": null,
  "results_url": null
}
```

Three fields must be nullable, because `ended_at`, `cancel_initiated_at` and `results_url` are `null` here. A new batch reports `processing_status` as `in_progress`, and `expires_at` falls 24 hours after `created_at`. The `id` is worth storing, since polling the batch later requires it.